Who picks the second model after Claude Opus 5.6 refuses a request? If the application writes the retry itself, a beta feature called fallback credit applies to Claude Opus 4.8, Claude Opus 5, and Claude Opus 5.5 alike. The alternative lets the refusal's category decide, with the caveat that certain categories lead to no model at all. That behavior belongs to server-side fallback, which is in beta on the platforms that support it, and it is requested with this setting:

```text
fallbacks: "default"
```